Post-incident rule proposals in Anthropic's On-Call Kit, which the kit calls alert-gardening, need tuning data, and the handoff needs somewhere to draw its on-call-health and intake-health numbers from. A single file in the anthropics/oncall-kit design serves both needs. It is `paging-log.md`, the monthly log to which the kit has Claude add an entry whenever it decides to page someone or not to page.